**Do new Claude Science chats on one SSH machine use the same packages?**

Two new chats can work from common package environments when both run sandboxed code on the same machine, connected to Claude Science over SSH, and the Claude desktop app is version 19.28495 or later. A machine that uses Slurm is excluded, as is one with a network home folder; chats on those machines don't get this sharing. When the conditions are met, the SSH chats share package environments.